A print shop's nightly job-planning agent runs in an environment that the shop hosts itself. The developer's design attaches two things to every run: a store of what the agent should remember, and the shop's templates from a GitHub repository. She intended to set it all up through a web form.

A scheduled deployment in Claude Managed Agents (beta) starts those nightly sessions, and one that targets a self-hosted environment can attach memory stores. The route matters. The deployment form in the Claude Console does not currently offer memory stores for self-hosted environments, so she attaches them through the API or the SDK.

The repository is a different matter. Both `github_repository` and `file` resources require a cloud environment, which rules them out for a self-hosted deployment. Getting the templates as a `github_repository` resource means targeting a cloud environment.